# Questions and Answers: Which Anthropic Terraform Provider Settings Work Where?

*What decides which settings apply?*
The `platform` argument of the Anthropic Terraform provider (public beta) does. It is `anthropic` unless set otherwise. Use `aws` for Claude Platform on AWS, `google_cloud` for Claude Models on Google Cloud (Anthropic managed), and `bedrock` for Amazon Bedrock.

*Can I use an `ant` CLI profile on a cloud platform?*
No. The `profile` argument, which names an `ant` CLI or workload identity federation profile, applies only when `platform` is `anthropic`. So does `base_url`, which `ANTHROPIC_BASE_URL` can also set. A block with `profile` ignores `ANTHROPIC_API_KEY` and `ANTHROPIC_AUTH_TOKEN`, and it can't be combined with `api_key`, `auth_token`, or `base_url`.

*Does `auth_token` mean the same thing everywhere?*
It doesn't. This sensitive argument is a bearer token, but it holds a Google access token on `google_cloud` and an API key on `aws`. `ANTHROPIC_AUTH_TOKEN` can set it when the platform is `anthropic`. It conflicts with `api_key` and `profile`, and Bedrock doesn't offer it.

*What else is missing on Bedrock?*
Besides `auth_token`, the arguments `organization_id`, `profile`, `api_key`, and `base_url` aren't available. The provider ignores `ANTHROPIC_API_KEY`, `ANTHROPIC_AUTH_TOKEN`, and `ANTHROPIC_BASE_URL` there. If `ANTHROPIC_BEDROCK_BASE_URL` is set, it stops.

*What does `betas` in the provider block do?*
It lists string values to send in the `anthropic-beta` header. They are sent for each resource and data source that has its own `betas` attribute, in addition to whatever that attribute contains.